Naming layers and making batch image edits are repetitive jobs that Claude can automate in the Affinity by Canva desktop app, according to a Claude marketplace listing. The same entry says users can build new tools and workflows, with custom dialogs, directly in Affinity, and can keep favourite workflows in the app's Scripting panel as reusable scripts. These three items are the key capabilities listed for the Affinity MCP server.